# Glossary: terms for Claude compaction and preserved thinking

These terms describe how compaction on Claude Platform interacts with thinking blocks. The feature is in beta under the header `compact-2026-09-04`. It is offered in beta on the Claude API, Amazon Bedrock, Claude Platform on AWS, Claude Models on Google Cloud (Google managed) and Microsoft Foundry.

**Compaction block.** The summary that the API writes and that stands in for the earlier messages of a conversation.

**Preserved thinking.** A property of certain Claude models, such as `claude-opus-5-6`, which check earlier thinking blocks against the conversation that produced them.

**Prefix check.** The name of that check. Replacing messages with a summary alters the conversation, yet the check accepts the replacement when the API authored the summary. That acceptance is why thinking can remain valid after compaction.

**Kept turns.** Turns that come after the compaction block. They have two origins. Some are recent turns that the application left out of the compaction request. Others arrived while the API was writing the summary in the background.

**Bound thinking.** Thinking produced once a compaction block is in place is bound to that block. Compactions that took place before the thinking existed have no bearing on its validity. It stays valid through later compactions as long as those meet the preserved-thinking conditions, one of which is that they run on a model with preserved thinking.

**Who needs these terms.** They concern an application only when two things are both true. It sends thinking blocks back to a model with preserved thinking, and it keeps turns after the compaction block, or after a summary or cut of its own. Any other application can ignore this interaction.